**Q: I changed the Claude desktop app over to my work account in the middle of a Claude Code session, and now I see the line below. I figured my Remote Control session would simply carry over to the new account. Can I resume it?**

```text
Remote Control stopped — the app running this session is now signed in to a different Claude account
```

No, it doesn't carry over. This message means the app hosting the session, which can be the Claude desktop app or an IDE, switched Claude accounts. Claude Code can't continue the ended Remote Control session under the new account. Start a new Remote Control session under the account the app now uses. The local Claude Code session keeps running without Remote Control.